A developer has an equipment brochure saved as a PDF, with a specifications table, a performance chart and several photographs, and wants Claude to answer questions about it. Sending the PDF lets Claude read the text, the pictures, the charts and the tables that it contains. The Claude Platform feature that allows this is PDF support.